**Q: Our docs go stale every time the code changes. How did Brex deal with that while rolling out Claude Code?**

Brex's Product AI team added checks to CI/CD, the automated build and deployment pipeline. The checks verify when code changes might make documentation outdated and prompt updates. Anthropic's October 2025 article lists this automated documentation among the best practices that became standard as Claude Code, Anthropic's agentic coding solution, spread across Brex. Hércules Gimenes, Software Engineering Lead on the Product AI team, stressed its value: "Having up-to-date documentation is something you can trust—it's so powerful."